**Q: I assumed `LanguageModelSession` was a class Anthropic ships in its Swift package. Why isn't it explained in the Claude API reference?**

Because it belongs to Apple. `LanguageModelSession`, `@Generable`, `Transcript` and `Tool` are all part of the Foundation Models framework, and Apple describes them at https://developer.apple.com/documentation/foundationmodels. The beta Claude for Foundation Models package contributes the provider conformance and types such as `ClaudeLanguageModel`, `ClaudeModel`, `AuthMode`, `ClaudeServerTool` and `ClaudeServerToolActivity`. The two sides meet when you hand a Claude model to Apple's session:

```swift
let model = ClaudeLanguageModel(name: .sonnet5, auth: .apiKey("YOUR_API_KEY"))
let session = LanguageModelSession(model: model, tools: [FindRestaurantsTool()])
```

Here `FindRestaurantsTool` is your own type conforming to `Tool`. Use `.apiKey` in development only, since anyone can extract the key from a shipped app.